**Reply to a founder asking for Claude Mythos 5.2**

Hi Tomasz,

You asked whether your screenshot-analysis prototype is blocked until your company can call Claude Mythos 5.2. It is not, and here is why.

Anthropic offers Claude Mythos 5.2 only to organizations that one of its verification programs has verified. Your company has not been through any of them, so the model is closed to you today. Claude Fable 5.2, however, is the same model, and its specifications and pricing are identical. Numbers you work out for one carry over to the other.

If you still want Claude Mythos 5.2, the route is an application. Anthropic runs more than one verification program, the Cyber Verification Program being an example, and you apply to the one that covers your use case.

On your technical questions, these figures describe Claude Mythos 5.2 and therefore Claude Fable 5.2 as well:

- **Can it read screenshots?** Yes. It accepts text and images as input. What comes back is text, so it can describe or analyze a screenshot.
- **How much fits?** The context window is 1M tokens. A synchronous Messages API request can produce up to 128K tokens of output.
- **Does it know the products in your screenshots?** That depends on their age. The reliable knowledge cutoff, meaning the date through which the model's knowledge is most extensive and reliable, is June 2026. The training data cutoff is the same month. For an interface that shipped later, include its description in the prompt.

Best,
Amara